While adding a preview capability to a code-review bot, a developer puts a new value in a request header to switch it on. The Claude API rejects the call, and the wording suggests a typo, yet the value looks right.

The header is `anthropic-beta`, and the response is a 400 `invalid_request_error` with this message:

```
Unexpected value(s) `<value>` for the `anthropic-beta` header.
```

Two different problems produce that identical text. Either the beta value does not exist, or it exists but is not enabled for the caller's organization. The message alone cannot tell them apart. A beta that the organization isn't enabled for shows up as a 400, so waiting for a 403 as the sign of missing access would mislead.

The developer should check both possibilities: the exact spelling of the value, and whether the organization has that beta enabled. Retrying the unchanged request won't help.